**Q: We run a production app on Firebase, and most of my day goes to logs, crashes, notifications and config rather than database work. Which of those can Claude Code reach through the Firebase plugin?**

All four appear among the key capabilities in the Firebase plugin's listing in the Claude plugin marketplace. For logs, the plugin retrieves Cloud Functions logs. Crashes are covered by Crashlytics issue tracking. Notifications are sent through Cloud Messaging, and configuration is handled through Remote Config template management. User authentication management is on the same list. The listing's sample prompts match several of these tasks, including "Get the Crashlytics issues from the last 24 hours" and "Send a test notification via Cloud Messaging".